**Where does the draft end up when I run the takedown skill in counter mode?**

When you run `/ip-legal:takedown --counter`, from the ip-legal plugin in Anthropic's claude-for-legal repository, the primary output goes to this path:

```
<matter-folder>/takedown/<slug>/counter-notice-v<N>.md
```

That file holds the content of the §512(g)(3) counter-notice, the DMCA response that seeks to get removed material restored. It is written for submission through the service provider's counter-notice intake. Before the file is committed, the skill instructs Claude to present the text in chat as plain text so that you can review it first.